**Q: We've got a CPT connector set up at our practice and I'm curious how the healthcare procedure-coding skill actually uses it. Does Claude type in a code number, or what?**

It starts from words. When a CPT lookup connector is available, the procedure-coding skill in the anthropics/healthcare repository tells Claude to search with `cpt_search_codes`, describing the service in plain words taken from the clinical note. Claude then confirms the result with `cpt_lookup_code`. The same search-and-confirm sequence covers both CPT formats that the skill handles: standard five-digit codes and Category II tracking codes, which are four digits plus F (####F). The skill's README calls this optional connector `cpt_codes` and says that it is used if one is configured.